Anthropic's guide "The AI Investment Firm" lists four main use cases for AI in middle-office operations. The first is reconciling positions and investigating breaks, which are mismatches found in reconciliation. The second is handing shared-inbox triage to an agent. The third is checking reports, notices and confirms (trade confirmations) against the firm's records. The fourth is briefing the team before market open.